"budget" is one of the components included in Long Session, a plugin listed on the Claude marketplace. According to the listing, budget checks CLAUDE.md, rules, skills and other configured files against their size budgets. For any of those files that are over budget, it suggests how to trim them. It ships alongside "handoff", the component that writes or updates a handoff document.